**Q: My C# app connects to an MCP server fine. How can I see what the server is able to do?**

Ask it for its tools. In the C# SDK for the Model Context Protocol (MCP), `ListToolsAsync()` on a connected `McpClient` returns the tools that the server makes available, and each one exposes its name as `tool.Name`:

```csharp
await using var mcpClient = await McpClient.CreateAsync(clientTransport);

var tools = await mcpClient.ListToolsAsync();
foreach (var tool in tools)
{
    Console.WriteLine($"Connected to server with tools: {tool.Name}");
}
```

In this code, `clientTransport` is the `StdioClientTransport` that holds the server's launch command. The loop prints one line per tool. Keep the `tools` variable around, since the chatbot tutorial later offers the same list to Claude through `ChatOptions`.